A Claude Managed Agents (beta) tool call that has stopped to wait for approval gets its answer from the application's event-streaming loop, the code that reads a session's events. That loop therefore needs logic for approval decisions, whether it asks a person or applies its own rule. This pausing behavior can occur when the agent's tools run under the permission policy named `auto`.